The false positives that a team actually runs into should drive changes to its security filtering rules, with the built-in default instructions serving as the starting point. This advice covers the criteria passed through the `false-positive-filtering-instructions` input. It appears under the label "Start with defaults" in the best practices that the Claude Code Security Reviewer GitHub Action's documentation gives for customizing false positive filtering.